**I'm a developer on our team's Anthropic organization and want to set up Workload Identity Federation this afternoon. What could block me?**

Three things. The first is your role: configuring Workload Identity Federation, which lets workloads call the Claude API with short-lived tokens from your identity provider, takes the admin role in the Anthropic organization. The second is the provider, which has to support OpenID Connect (OIDC) and expose a reachable JWKS endpoint, where Anthropic fetches the public keys that verify JWT signatures. An air-gapped cluster can meet this requirement with a JWKS document that you paste in. The third is the workload itself, which must have a way to obtain an identity token from that provider.